A commerce flow can run before every backing system exists, because a backend method with no system behind it is written as a typed stub. How much else must be written depends on the project. With the registry and executor imported, a Python project needs only the backend methods. A ported project additionally carries over tool contracts from `shopping-agent/core/shopping_agent/tools/registry.py` or `merchant-agent/core/merchant_agent/tools/registry.py`, together with handlers from the `executor.py` of its role. This is the tool-wiring step of `/add-commerce-flow`, a commerce-builder command from anthropics/commerce-agents.